A question like "what gaps are open" or "remediation status" is answered in Claude's Regulatory Legal plugin by a tracker of items flagged but still unclosed. From it, a gap can be risk-accepted using the `--accept` flag, or closed like this:

```
--close GAP-ID
```

This tracker is the `gaps` skill, which the plugin exposes through the command `/regulatory-legal:gaps`.